**Briefing: warehouse cost and session parameters in the Snowflake SQL API v2**

This briefing summarizes the endpoint reference of the snowflake-api skill in Anthropic's claude-tag-plugins repository.

*Billing.* A running warehouse is billed per second. A 60-second minimum applies each time it starts or resumes, and an auto-resume from the suspended state counts. Queries that land on an already-running warehouse do not each incur that minimum. A suspended warehouse resumes automatically on the first query and suspends automatically after idle time. For metadata queries and small scans, the reference recommends `XSMALL`.

*Result cache.* Identical queries from the same role are answered from the result cache for free, with no warehouse time. The session parameter `USE_CACHED_RESULT` defaults to `"true"`; setting it to `"false"` bypasses the cache when fresh data is needed.

*Other session parameters.* Every session parameter travels as a string value in the request's `parameters` object.

- `STATEMENT_TIMEOUT_IN_SECONDS` is a server-side hard cap on statement runtime and uses the account default.
- `QUERY_TAG` is free text for auditing, defaults to `""`, and appears in `QUERY_HISTORY.QUERY_TAG`.
- `TIMEZONE` sets the session timezone for `TIMESTAMP_LTZ` and `CURRENT_TIMESTAMP`, falling back to the account default.
- `BINARY_OUTPUT_FORMAT` is `HEX` by default and can be `BASE64` for binary columns.
- `DATE_OUTPUT_FORMAT`, `TIME_OUTPUT_FORMAT` and `TIMESTAMP_*_OUTPUT_FORMAT` use the account default and affect only cast-to-string. They leave the raw encoding of the response's `data[]` unchanged.

```json
{
  "statement": "SELECT ...",
  "parameters": { "QUERY_TAG": "sql-api", "TIMEZONE": "UTC", "USE_CACHED_RESULT": "false" }
}
```